**What a successful tag update returns**

When a change to a Claude project's tags succeeds, the status is 200 and the body describes that project's tags:

```json
{"claude_project_id": "claude_project_id", "tags": {"foo": "string"}, "type": "project_tags"}
```

Here the project's ID sits beside a map from tag key to value. This response from Update Project Tags, in the beta Admin API that eligible Claude Enterprise organizations can use, is called a `BetaProjectTags` object.